A locksmith-dispatch startup is porting its terminal runbook to Google Cloud billing. Two steps look doubtful: one redirects requests to another address, and one starts the ready-made worker for a self-hosted agent.

Neither step carries over to Claude Models on Google Cloud (Anthropic managed), the Claude API that Anthropic operates through a Google Cloud project. On this platform the `ant` CLI doesn't use the `--base-url` flag or the `ANTHROPIC_BASE_URL` variable, so the redirect step changes nothing. The override that applies is `--google-cloud-base-url` or `ANTHROPIC_GOOGLE_CLOUD_BASE_URL`. The URL given there receives the Google token, so it should be unset once it is no longer wanted.

The worker step relies on `ant beta:worker`, which isn't supported on this platform. Managed Agents does work there through the platform's SDK clients (in beta), but the team has to write any self-hosted worker itself.